**Q: So does Claude just dream up outfits from scratch in J.Crew's Style Advisor?**

It doesn't. Every recommendation in Style Advisor, the Claude-based AI stylist that J.Crew launched on JCrew.com on November 12, 2026, starts from looks that J.Crew's stylists created for the brand's catalog shoots. Style Advisor shows those looks in photos so that customers see the full outfit. According to Anthropic's article about the launch, the fact that every look comes from J.Crew's stylists is what keeps the recommendations consistent with J.Crew's styling point of view.